**We're about to put an agent that uses MCP tools and strict tools under Inference hooks. Any failure mode I should test before rollout?**

Test the path where a strict call goes wrong. Strict tool use (`strict: true` on a Claude API tool definition) constrains inputs to your JSON Schema, yet a call might not match that schema or might name a client tool the request lacks. In a request that Inference hooks govern, the response can then stop with `schema_enforcement_failed` rather than going on to run server tools or MCP tools. Your code shouldn't assume that the server or MCP work happened. Discard a response with that stop reason, and don't run any of the tool calls it contains.